**`It went directly, not through your proxy`**

`It went directly, not through your proxy` is a message that comes from an HTTP hook in Claude Code, and it says that the hook's request bypassed the proxy. There are two ways to respond. One is to check that the server the hook calls is running on your machine. The other is to read the rest of the message and apply the fix that it gives.